**I'm building my first RAG eval and my pipeline's answers run much longer than my reference answers. In Anthropic's cookbook example, did the judge model penalize that kind of thing?**

It didn't. In the recorded run of the Claude Cookbook's retrieval augmented generation (RAG) guide from July 2, 2024, the Claude 3.5 Sonnet judge looked at substance. A generated answer passed when it preserved the core content of the reference answer. Rephrasing and added detail were accepted on two conditions: nothing contradicted the reference, and no critical information was missing.

One example was a question about launches in Europe and Canada. The generated answer added specific days that the reference didn't have, and the judge still marked it correct because the months and the order matched.